Is the Bedrock Mantle client mandatory for calling Claude on Amazon Bedrock's `bedrock-mantle` endpoint? It isn't, provided the caller authenticates with a bearer token. The token is handed over as though it were an API key, and the client's base URL becomes `https://bedrock-mantle.{region}.api.aws/anthropic`, for example `https://bedrock-mantle.us-east-1.api.aws/anthropic`. Python names these two settings `api_key` and `base_url` on the standard `Anthropic` client. The limit of this shortcut is authentication: a client set up this way cannot sign requests with AWS SigV4.